**The `system` parameter**

`system` is the parameter of the Claude API's `messages.create` call that holds the system prompt, the text that shapes Claude's persona and behavior. It sits at the top level of the request, next to `model`, `max_tokens` and `messages`. In this Anthropic TypeScript SDK example, where `client` comes from `new Anthropic()`, it asks for a brief senior reviewer:

```typescript
const response = await client.messages.create({
  model: "claude-sonnet-5",
  max_tokens: 2048,
  system: "You are a terse senior code reviewer. Give feedback in one paragraph.",
  messages: [
    { role: "user", content: "Review this code: function add(a, b) { return a - b; }" },
  ],
});
```